`transparency_log_leaf_index` is an optional number (or null) on the `anthropic_access` activity, the record of an Anthropic employee accessing customer data that the Claude API returns from `GET /v1/compliance/activities`. It holds the transparency log's org-scoped leaf index for the activity when the activity was ingested through that tamper-evident log. Activities recorded before transparency-log coverage, or outside it, do not have it. The value is only an unverified lookup hint, and its presence is never evidence of log inclusion. Verify the log's inclusion proof before treating the activity as tamper-logged.